**Retrieve a Memory Version with curl**

The Claude API's beta Retrieve a Memory Version endpoint returns one entry from a memory's history. On `api.anthropic.com`, the curl request puts the store ID and version ID in the URL, sets the version and beta headers, and passes the API key as a bearer token:

```bash
curl https://api.anthropic.com/v1/memory_stores/$MEMORY_STORE_ID/memory_versions/$MEMORY_VERSION_ID \
    -H 'anthropic-version: 2026-10-21' \
    -H 'anthropic-beta: agent-memory-2026-07-22' \
    -H "Authorization: Bearer $ANTHROPIC_API_KEY"
```